**Spelling the refusal category field when logging it**

`stop_details.category` is the refusal category field on a Claude API response. Java and PHP spell it `stopDetails.category`, while C# and Go spell it `StopDetails.Category`. Recording it together with `model` for each refusal shows which prompts and models produce refusals. A Python example:

```python
if response.stop_reason == "refusal":
    print(response.stop_details.category, response.model)
```

API tracing is a second debugging tool: a request's span has the refusal category and the model that served the request.